To switch a single Claude Code plugin on or off, identify it as `plugin-name@marketplace-name` and give it `true` or `false`. Any of the four settings scopes can hold these entries: user (`~/.claude/settings.json`), project (`.claude/settings.json`), local (`.claude/settings.local.json`), or the managed settings an organization deploys. The entries live in an object, unset by default, named `enabledPlugins`:

```json
{
  "enabledPlugins": {
    "deployment-tools@team-tools": true,
    "experimental-features@personal": false
  }
}
```